**Inspecting Code Versus Changing It: Features of the Ruby LSP Plugin Compared**

The Ruby LSP plugin for Claude Code, as described in its Claude marketplace listing, has features that can be sorted into two groups. Some help a developer look at Ruby code, and others alter it.

| Purpose | Features | Edits code? |
|---|---|---|
| Navigation | Find references, workspace-wide symbol search | No |
| Reading | Semantic highlighting, inlay hints, folding ranges | No |
| Analysis | Syntax errors and linting violations surfaced inline | No |
| Refactoring | Rename symbol, extract-to-variable, extract-to-method | Yes |
| Quick fixes | Code actions | Yes |
| Formatting | On save or on demand, range formatting, on-type completion of `end` tokens | Yes |

**The inspecting group.** Find references lists the places where a name is used, while symbol search looks for named items such as classes and methods across the whole workspace. Semantic highlighting (marking code by meaning), inlay hints (annotations shown within code) and folding ranges (collapsible blocks) are there to make Ruby easier to read and understand. Analysis brings up two kinds of problem inline: syntax errors and linting violations, which are breaches of the rules that a code checker applies.

**The editing group.** Refactoring means restructuring code without changing its behavior. The plugin can rename a symbol or pull code out into a variable or a method, and its code actions supply quick fixes. Formatting keeps code consistent and runs either when a file is saved or when requested. Range formatting limits the change to part of a file, and on-type completion fills in `end` tokens during typing.